Asking "Tell me about IChatClient" with a remote MCP server's tools attached takes only a few statements in the Anthropic C# SDK. Assume `chatClient` was built with `client.AsIChatClient("claude-opus-5-6").AsBuilder().UseFunctionInvocation().Build()` on an `AnthropicClient`. The prompt travels with a `ChatOptions` object, whose `Tools` list is filled from the server. The object that connects to the server and lists its tools is `McpClient`, from the namespace `ModelContextProtocol.Client`.

```csharp
using ModelContextProtocol.Client;

McpClient learningServer = await McpClient.CreateAsync(
    new HttpClientTransport(new() { Endpoint = new("https://learn.microsoft.com/api/mcp") }));
ChatOptions options = new() { Tools = [.. await learningServer.ListToolsAsync()] };

var response = await chatClient.GetResponseAsync("Tell me about IChatClient", options);
```